**Keeping business logic in one place and analysis recurring**

To hold business logic in a single place, a Millentic setup uses saved queries and models; to deliver recurring analysis, it uses reports. Dashboards, scheduled automations and forms belong to the same setup. Claude can both create and edit all of these resources, in addition to the internal apps known as Interfaces, when it works through the Millentic connector from the Claude marketplace.